**Q: Multi-turn chat on the Claude API. The first model refused turn two, and I suspect it will refuse turn three. How do I avoid paying for that again?**

Keep sending the `fallbacks` field on later turns. With server-side fallback (beta), which retries a refused request on another model, this lets sticky routing skip the first model. A skipped attempt isn't billed, so you avoid paying for a try that's likely to be declined. That matters because a decline partway through output is always billed, and a decline before any output is billed in the billed categories.

One detail affects your cost estimate: a turn that sticky routing served gets no fallback credit, the credit that otherwise shows as cache reads in place of cache writes on the fallback attempt's usage entry.